**Q: We already pull everything from the Compliance API Activity Feed into our SIEM. Do I need a second integration for Security posture events?**

No separate integration is needed to receive them. Security posture activities are part of the Compliance API Activity Feed at `GET /v1/compliance/activities`, with the type `org_security_control_attestation_updated`. Any integration that reads the whole feed already gets them.

The one condition concerns filtering. If your requests set an `activity_types[]` filter that leaves this type out, these activities never reach you. Look at the query your collector sends. With no such filter, they arrive with everything else, provided your organization has these activities and someone has made or changed an attestation (a recorded statement about a security control) since recording began for your organization.